**Q: How do I see the status of my MCP servers in Claude Code?**

Run `/mcp` inside a Claude Code session:

```
/mcp
```

That command checks the status of your MCP servers. MCP is the open standard those servers implement, and `/mcp` is the direct way to look at them when you suspect one isn't loading. If you aren't sure that MCP is the problem, `/doctor` casts a wider net: it runs an automated check of your installation, settings, extensions, and context usage. If the symptom is high CPU or memory use and you suspect an MCP server, restart with `claude --safe-mode`, which tests whether a plugin, MCP server, or hook is responsible.